**Finding the edges of each part of a reply**

Amara develops a warehouse assistant that displays Claude's replies as they are written. She wants each distinct part of a reply in its own panel, and she has been guessing at the boundaries by looking for blank lines.

Response streaming in the Claude API marks those boundaries explicitly. A streamed message holds content blocks, and two events frame each one. ContentBlockStart marks the start of a new block containing text, tool use, or other content. ContentBlockStop signals that the current content block has been completed. Between them come ContentBlockDelta events, which carry the chunks of generated text.

Amara opens a panel at ContentBlockStart and closes it at ContentBlockStop. To see these events in the Claude Python SDK, she adds `stream=True` to `client.messages.create` and loops over the result. The simpler `stream.text_stream` interface filters out everything except text.